**zoom-meeting-sdk-windows: raw capture files have no headers**

The zoom-meeting-sdk-windows skill, part of the partner-built Zoom plugin in Anthropic's GitHub repository anthropics/knowledge-work-plugins, covers the native C++ Zoom Meeting SDK for Windows. It explains that the raw YUV video files and raw PCM audio files captured through that SDK carry no headers. Because of this, anyone playing them with ffplay or converting them with ffmpeg has to state the format explicitly on the command line, as in the skill's audio example:

```cmd
ffplay -f s16le -ar 32000 -ac 1 audio.pcm
```